Priya maintains an internal support bot built with Anthropic's TypeScript Agent SDK. Her colleagues want a sidebar of earlier conversations, and she has started keeping her own spreadsheet of conversation IDs so that she has something to display.

The `@anthropic-ai/claude-agent-sdk` package already includes a function for this. `listSessions()` discovers past sessions and returns light metadata about each one, which suits a sidebar. It can be scoped to a single project directory or cover every project.

```typescript
function listSessions(options?: ListSessionsOptions): Promise<SDKSessionInfo[]>;
```

Because the options argument is optional, Priya can call it with nothing and get sessions from all projects:

```typescript
import { listSessions } from "@anthropic-ai/claude-agent-sdk";

const sessions = await listSessions();
```

The promise resolves to an array of `SDKSessionInfo` objects, one metadata record per session, and her sidebar can render those in place of the spreadsheet.